A handler that dispatches tool calls by name has to recognize `str_replace_based_edit_tool` once a Claude Haiku 3 or Claude Haiku 3.5 editing workflow runs on Claude Haiku 5.5. Any workflow step that counted on reverting a change with `undo_edit` needs rethinking too, since that command is absent from the version the migration calls for. Both points come from the same version of the text editor tool, `text_editor_20250728`.